# Decision guide: what to do with a personal Claude account after joining an organization

A person with a personal Claude account (Free, Pro, Max, or Ultra) on the same email address as a Team or Enterprise organization can keep both accounts or select "Use your organization only," which opens two options.

| Option | What reaches the organization | Personal account | Reversible? |
|---|---|---|---|
| Bring what you can | Eligible content | Closes and is deleted with whatever is left in it | No, once "Move now" is clicked |
| Start fresh | Nothing | Closes, and its data is deleted | No |

Deletion follows Anthropic's data retention practices in both cases. After choosing Start fresh, you can usually download a copy of your data on the next step, though original uploaded files are left out.

**Is the account very large?** When it holds too much data to move, the screen says so and Bring what you can isn't offered. You can keep both accounts. Start fresh remains available, but it moves nothing and is permanent.

**Has the organization turned on HIPAA readiness or customer-managed encryption keys (CMEK)?** Then neither these choices nor "Close your personal account" appears, and the personal account stays as it is.

**Did an admin start the process?** On Enterprise plans only, admins can claim every existing personal account on the organization's verified domain. You receive an email and an in-product notification, with a deadline at least 30 days out for choosing between bringing what you can and starting fresh. Under HIPAA readiness or CMEK, the notice and deadline still arrive but bringing data isn't offered. Export what you want before the deadline (the export omits original uploaded files), then start fresh.